Precision, recall and specificity are the metrics that Claude Platform's eval health checklist prefers for a classification-style eval containing both positive and negative cases. Precision is the share of predicted positives that are truly positive, recall is the share of actual positives that are found, and specificity is the share of actual negatives correctly rejected. The checklist favours these over accuracy alone, and gives the advice as part of its class balance check.